A graduate student uses Claude Code under WSL2 with sandboxing enabled and filesystem isolation on. Yesterday he force-killed a session, and today `claude doctor` lists an empty read-only file in his project. He wants to know where it came from.

The warning is "Sandbox mask files left behind at write-deny paths." A mask file is a 0-byte read-only placeholder at a path the Claude Code sandbox denies writes to. A session leaves one behind in two situations: where it was killed, or where it exited while a sandboxed command was still running. His forced kill fits the first, and exiting during a long sandboxed test run would fit the second.

The warning appears on Linux and WSL2. To clean up, he quits every Claude Code session that can write there, waits for leftover commands to finish, and removes each listed file with `rm <path>`.